Handling Claude's tool inputs reliably across model versions means never matching against their raw serialized text. Claude model versions escape Unicode and forward slashes differently, so a string comparison can fail with newer models on the Claude API. Parse the JSON first, using `JSON.parse()` in JavaScript or `json.loads()` in Python. Here in JavaScript, `serializedInput` is the JSON text of the tool input:

```javascript
const toolInput = JSON.parse(serializedInput);
```